An IT trainer at a school district is documenting the staff Slack channels. For each one, he wants to record whether someone chose how Claude takes part there or whether no choice has been saved.

The read-only `sources.reply_mode` attribute tells him. It belongs to `anthropic_beta_claude_tag_slack_channel`, the resource in the public beta Anthropic Terraform provider for a Slack channel set up for Claude Tag. The reply mode is how Claude takes part in the channel, and `sources.reply_mode` names the settings level it comes from.

When the channel stores a reply mode, that level is the channel. With `include_inherited=true`, which gives the settings that apply in the channel instead of only those it stores, and no stored mode, the level is `default`. Only a channel takes a reply mode, so a workspace cannot be given one to pass down.